**`inference_geo` after leaving the `anthropic` provider**

`inference_geo` pins the region where an agent's inference runs, and a self-hosted Claude Managed Agents server honors it only with the `anthropic` inference provider. Once the server switches to a different provider, agents that already have the field continue to run, and their region remains visible. The server disregards that region and gives no warning. Before making the switch, verify that the new provider runs in the region those agents pin.